**Reviewing an organization's Claude Tag Bundles**

An administrator reviewing Bundles, the Claude Tag objects that can hold Plugins, repositories, credentials and domains, can fetch them in order of `created_at` with the newest at the start. The result leaves out any Bundle that Claude Tag manages for itself, so such a Bundle will not be found there. The endpoint in Anthropic's beta API is List Bundles, `GET /v1/organizations/claude_tag/bundles`.